**I'm drafting our operations runbook for Claude in Microsoft Foundry. What belongs under "logging"?**

Three points cover it.

- **Window:** Anthropic recommends logging your activity on at least a 30-day rolling basis. The purpose is to understand usage patterns and to investigate any potential issues.
- **Ownership:** Azure's logging services are configured within your own Azure subscription, so your team sets them up there.
- **Access:** Enabling logging does not give Microsoft or Anthropic access to your content beyond what is necessary for billing and service operation.

For the tooling line in the runbook, name Azure Log Analytics, which queries and analyzes request/response logs.